"Zero Trust for AI Agents", a guide published by Anthropic, assigns a role to each of six security capabilities. Identity enables attribution and access control. Observability reveals what happened. Behavioral monitoring detects anomalies. Input and output controls prevent attacks at boundaries. Integrity protections enable recovery. Defensive operations move at the speed of the threat. The guide attaches a warning to the list: when one capability is skipped, attackers exploit the gap.